`member_gained_count` and `member_lost_count` are fields of the `claude_artifact_moved` activity in the Compliance API feed (`GET /v1/compliance/activities`). The first counts people with whom the folder holding the Claude artifact, or a folder containing it, was individually shared after the move when none was before. The second counts the reverse: individually shared before, and none after. People reached only through a group or organization-wide sharing are left out, so zero does not show that nobody gained or lost access. Those counted as lost may still reach the artifact another way.